For streaming transcription during a Zoom meeting, the mixed audio has to reach the transcription service as it arrives. In the AI Meeting Assistant scenario of the Zoom plugin's Meeting SDK Linux guide, each buffer is sent to an AssemblyAI WebSocket from inside the `onMixedAudioRawDataReceived` callback:

```cpp
transcription_ws.send_audio(data->GetBuffer(), data->GetBufferLen());
```

The same class also keeps an `AIClient ai_client`, commented as Anthropic/OpenAI. It derives from `IZoomSDKAudioRawDataDelegate` and is named `AIAssistantAudioDelegate`.